# Worked example: a local web search on Claude Pro

Dana has a Claude Pro account, one of Anthropic's consumer plans alongside Free and Max. Working in Claude on the web, Dana types, "Find bike repair shops near me," and Claude uses web search to answer.

**What location may be used for the search?** Finding local results is a case where web search benefits from location data. Claude may therefore use Dana's IP address to work out a coarse-grained location, which is a broad area at the city/region level. The word "may" matters: Claude can use the IP address this way, but it is not stated to do so on every request.

**Is Dana required to allow it?** No. Using location to enhance product features is optional on consumer plans. Had Dana disabled it beforehand, location data would not be used to enhance this search.

**Is that the only location use?** A second one applies regardless of Dana's choice. For platform security and anti-abuse, Anthropic infers where users are, and this inference differs from the search-related one in three respects:

- **Granularity:** it works at the country/region level, while the web search use works at the city/region level.
- **Inputs:** it draws on the IP address and other signals, while the web search use draws on the IP address.
- **Control:** it is mandatory and cannot be toggled off, while the web search use can be disabled.

With the feature use enabled, both can apply to Dana's account. With it disabled, the country/region inference remains.